To learn which resource a delete call removed from a Managed Agents session, look at the confirmation that the Claude API returns from `DELETE /v1/sessions/{session_id}/resources/{resource_id}` (beta). The deleted resource's ID comes back as a string, such as `sesrsc_011CZkZBJq5dWxk9fVLNcPht`. Within the `BetaManagedAgentsDeleteSessionResource` object, the field that carries this ID is `session_resource_id`.